Farid's security-camera installer app uses Claude Opus 4.6 (`claude-opus-4-6`) to size a system: look up the floor plan, check stock, price the cabling. He wants Claude to pause and reason after each lookup. A colleague passes along a beta name, `interleaved-thinking-2025-05-14`, and Farid spends an afternoon checking it for typos because adding it changes nothing.

There is no typo. That beta adds thinking between tool calls to extended thinking, the deprecated Claude API setting with a fixed `budget_tokens` budget, but only on models where interleaving works. Claude Opus 4.6 ignores the beta, so sending it has no effect. On Claude Opus 4.6 the way to get thinking between tool calls is adaptive thinking, selected through the thinking type:

```json
{"thinking": {"type": "adaptive"}}
```